# Annotated listing: a Go struct filled in by Claude

This program asks Claude Opus 5.6 to read a job posting and return JSON that follows a schema, the structured outputs feature called JSON outputs. It uses the Go SDK's struct-as-schema support, which is in beta.

```go
type Posting struct {
	Title  string `json:"title"`
	City   string `json:"city"`
	Remote bool   `json:"remote"`
}

func main() {
	client := anthropic.NewClient()

	var posting Posting // (1)
	_, err := client.Beta.Messages.New(context.Background(), anthropic.BetaMessageNewParams{ // (2)
		Model:     anthropic.ModelClaudeOpus5_6,
		MaxTokens: 1024,
		Messages: []anthropic.BetaMessageParam{ // (3)
			anthropic.NewBetaUserMessage(anthropic.NewBetaTextBlock(
				"Extract the posting: Data analyst wanted in Oslo, office attendance required.",
			)),
		},
		OutputConfig: anthropic.BetaOutputConfigParam{ // (4)
			Format: anthropic.BetaJSONOutputFormatParam{Schema: &posting},
		},
	})
	if err != nil { // (5)
		panic(err)
	}

	fmt.Printf("%#v\n", posting)
}
```

1. The empty variable is declared first because it will receive the result.
2. The call goes through the beta client. A developer who needs the stable `client.Messages.New` has to supply a raw JSON schema in place of the struct.
3. The message slice, the user message constructor and the text block constructor all have `Beta` in their names, matching `BetaMessageNewParams`.
4. The pointer does two jobs. The SDK generates and transforms the JSON schema from the tagged struct, and it unmarshals the response into `posting`.
5. The message is discarded with `_`, but `err` is tested before `posting` is used.

Developers arriving from other Claude SDKs may look for the result on the response. TypeScript exposes `response.parsed_output`, C# has `block.Parsed()` on content blocks, Java uses a text block's `.text()`, and PHP has `$message->parsedOutput()`, which gives `null` or an error array when parsing fails. On Go's beta route the answer is already in the caller's variable.